A tool call in Claude Managed Agents can sit unanswered even though the session still reports `running`. This happens with async tools, where the session need not go idle while a call is pending. An application that relies on the beta `session.status_idled` webhook to spot waiting calls may therefore miss them. The session's event stream is the right place to pick up these calls and respond as each one arrives.